**Q: Our GCP project already has other workloads and IAM bindings. Could the Claude Gateway Terraform example overwrite those bindings, or switch off APIs when I remove it?**

Two guard rails in the Cloud Run example (`examples/gateway/gcp/terraform/` in the anthropics/claude-code repository) address those worries. IAM uses non-authoritative `_member` resources, so other project or secret bindings are never clobbered. APIs are set with `disable_on_destroy = false`, so tearing down the config never disables them.

Both belong to a set of guard rails tuned so that accidental deletion is hard while greenfield teardown stays easy. The others are `deletion_protection = true` by default on Cloud SQL and Cloud Run, and `deletion_policy = ABANDON` on the Private Services Access peering.